**Looking for a lifecycle state on a session from a user's machine**

A dashboard that wants a lifecycle state for each Claude Enterprise session run on a user's machine (a local session) gets none from the Compliance API. The server tracks no lifecycle for these sessions. It holds the individual Claude API calls that the client made, each subject to retention on its own, and retention determines whether the session can be seen. The time of the last call is available as `updated_at`; the field that is missing is `status`.